An attorney keeps one running thread with Claude for everything. This morning she reviewed a contract in it, and after lunch she asked the same thread for a meeting agenda. That small request used far more of her allowance than she expected.

In Claude for Government, Claude rereads the conversation every time she sends a message, so long conversations use up the allowance faster. The first message in a long conversation after a break can use much more.

Two habits help. She should finish long work such as the contract review in one sitting. She should also start a new conversation for unrelated work like the agenda, or whenever she returns and does not need the earlier messages.